**Design note: a daily job that tracks tagged and untagged usage**

**Purpose.** The job reports daily usage and cost for each value of the project tag `cost_code`, and separately measures usage that has no `cost_code` value. It uses the Usage and Cost Analytics API on Claude Platform.

**Status of the feature.** Reporting by project and project tag is in beta, under the beta header `analytics-usage-cost-2026-08-24`. The usage endpoint and the cost endpoint both take the project and tag parameters, so one function builds them for both calls.

**Per-value figures.** The job sends `group_by[]=tags.claude_project[cost_code]` and gets rows for each value from a single request. This choice also affects what gets logged. A tag filter places its key and values in the URL, where request logs can capture them, whereas grouping leaves the values out. The key `cost_code` appears in the URL under either approach, and the grouped request has to stay within the grouping limits.

**Constraints on the grouped request.** The job sets `time_bucket_width` to `1d`, which makes `ending_at`, the end of the range, mandatory. Adding another dimension such as `model` would also require it. Neither `rbac_group_id` grouping nor an `rbac_group_ids` filter can be added to a request that groups by project tag.

**Untagged figures.** A second request uses an empty filter entry:

```text
tags[claude_project][cost_code][]=
```

Through the SDK or the `ant` CLI, the equivalent is an empty string as the value.

**Known hazard.** A mistyped key can distort the result. For a key that the organization hasn't created, the empty entry matches all usage, so everything would look untagged. A real value on that same key would match nothing.